**What is a beta header actually for?**

*New to the Claude API. The MCP tunnel example has me pass a string starting with `mcp-client-`, and I have no idea why it's there.*

That string is a beta header value. On Claude Platform, beta headers give you access to experimental features and new model capabilities before they become part of the standard API.

In your case, the feature is calling Model Context Protocol (MCP) servers from the Messages API, including private servers reached through an MCP tunnel, which is in research preview. The request needs one of `mcp-client-2026-11-21`, `mcp-client-2026-09-15` or `mcp-client-2025-11-20`. Raw HTTP requests carry it in the `anthropic-beta` header. With the Python SDK, you call `client.beta.messages.create` and pass, for example, `betas=["mcp-client-2025-11-20"]`.